**Project files and dumps that a 3P reset misses**

Completing every step of a full reset of Claude Desktop on third-party (3P) can still leave a user's project files on disk. In version 20.24353.0 or later, the app may have created a `Claude/Projects` folder inside an allowed folder, and files added to projects can sit there. On Windows, a second item also needs separate removal: the memory dumps that Windows made.